A solo developer runs a recipe and meal-planning chatbot on Claude Opus 5 and wants full control over what happens when a message is declined. Today the bot shows an apology and the chat stalls.

Claude Platform supports handling this in application code, in three steps. The code detects the refusal, sends the request to a second model, and then keeps the conversation on that second model for later turns.

For the retry, set `model` to the second model's ID on the platform in use. A retry that redeems fallback credit with a credit token needs a permitted fallback model, which for Claude Opus 5 is `claude-opus-4-8` alone. A retry with no token can go to any model. The second model validates the request like any other, so check model-dependent fields: Claude Opus 4.8, for instance, runs without thinking when the request has no `thinking` field.